# Choosing how to retry a refused Claude request

Claude Platform offers three ways to get an answer after a model refuses a request. The right one depends on how the application calls Claude and what its model and platform allow.

**Server-side fallback.** The API does the retry. Pick this option whenever it is available to you, since it takes one request where client-side fallback takes two.

**Client-side fallback (beta).** SDK middleware, code that wraps each request, resends the refused request to models you list. It is the fitting choice in these situations:

- You call Claude through an SDK, and the API can't retry for your model or platform.
- You want a single setting to apply to every request from a client.
- You want to pick the fallback models and hold each conversation on whichever one answered.

**A retry you write yourself.** Take this route, using fallback credit, if you call the API over HTTP or need custom logic. Fallback credit is what keeps a retried, cached conversation from being billed as a second cache write.

One boundary overrides the list above. Client-side fallback exists only on the Messages API, so an application built on Managed Agents can't use it and has to handle the refused turn separately.

Platform is worth checking too. Client-side fallback is offered in beta on the Claude API, Amazon Bedrock, Amazon Bedrock (bedrock-runtime), Claude Platform on AWS, Claude Models on Google Cloud (Anthropic managed), Claude Models on Google Cloud (Google managed), and Microsoft Foundry.